**My manager wants a ceiling on our Claude Platform on AWS bill that's lower than the tier cap. How strict can I make it?**

A user with the Admin role can set a monthly limit at `platform.claude.com/spending/spend-limits`, for the whole organization or for a single workspace. Limits are in US dollars at list prices. When usage reaches one, requests fail with HTTP 400 until you raise or remove the limit, or until 00:00 UTC on the first day of the next month.

Tell your manager the ceiling isn't exact. Spend can take about 2 hours to reflect recent usage, so usage can pass your limit, or the tier cap, before requests begin failing. That overshoot is billed.